**If customer-paid calls all go out under the company's profile, how does Anthropic know which human made one?**

Through `metadata.user_id`, if you choose to send it. In Linked billing (beta on the Claude API), a request that the customer's Claude organization pays for names the customer's organization-level profile, not the person's own profile. To identify the person as well, put an opaque ID in `metadata.user_id`. It must never be a name, email address, or phone number. With the Python SDK:

```python
message = client.beta.messages.create(
    model="claude-opus-5-6",
    max_tokens=1024,
    messages=[{"role": "user", "content": "Hello, Claude"}],
    betas=["user-profiles-billing-2026-10-01"],
    user_profile_id="uprof_01HV9Z",  # the customer's profile
    billing_policy={"type": "billing_policy", "bill_to": "user_profile"},
    metadata={"user_id": "u_8f3a21c7"},  # opaque ID for the person
)
```

The `user-profiles-billing-2026-10-01` beta header is required because the request sends `billing_policy`.